**Q: Seven skills in Appointment Booking for GoHighLevel map to calendar tasks. What is `more-gohighlevel-tools` for, and when is it supposed to be used?**

It covers what the appointment skills do not. In MakeBox's Appointment Booking for GoHighLevel plugin, `more-gohighlevel-tools` reads or changes any part of GoHighLevel other than appointments, and it shows everything MakeBox can do there. Its description says to use it "when no other installed skill fits, always before the first tool call". The plugin's listing says the MakeBox tools for GoHighLevel come to more than 700 actions, for areas such as contacts, conversations, deals, workflows, invoices, emails, social posts and AI agents.